**Q: What's the startup order for a fixed agent team with the Anthropic Python SDK? Do I just gather all three?**

The Claude Cookbook's async multi-agent orchestration recipe treats the lead differently from the helpers. Its `run_team` function first registers every name with the `Hub`, the shared object that holds agent inboxes, before any agent starts. Helpers then launch as background tasks, and the lead is awaited directly. `run_agent` is the recipe's tool-use loop, `TASKS` maps names to persona tasks, and each system prompt names the agent and its peers.

```python
TEAM_SYSTEM = "You are {name}, one of 3 agents working together (peers: {peers})."

hub = Hub()
names = list(TASKS)  # lead, helper1, helper2
for n in names:
    hub.register(n)

helper_tasks = [
    asyncio.create_task(
        run_agent(
            hub,
            n,
            system=TEAM_SYSTEM.format(name=n, peers=[p for p in names if p != n]),
            first_user_turn=TASKS[n],
        )
    )
    for n in names[1:]
]
answer = await run_agent(
    hub,
    "lead",
    system=TEAM_SYSTEM.format(name="lead", peers=names[1:]),
    first_user_turn=TASKS["lead"],
)
```

Whatever the lead's call returns is the team's final answer.